The Bedrock client is the piece that an application's server uses to call Claude on AWS Bedrock (Amazon Bedrock). It runs on that server. After the server receives a request holding the user's text from the chat interface, it uses the Bedrock client to make a request to AWS Bedrock, where a Claude model processes it and generates a reply.